**Q: I'm new to Anthropic's teacher skills. If I ask `k12-lesson-plan-creation` for a lesson, which documents are meant just for me as the teacher?**

Every lesson package includes two teacher-facing documents, as required by the skill's output contract (`references/output.md` in the GitHub repository anthropics/k12-teacher-skills, the file of hard requirements for document content). One is the lesson plan, which follows the section structure set by the skill's subject file. The other is the observation template. That template explains how to use it, lists the look-fors (what to watch for in students' work) and the anticipated misconceptions, and leaves room to note what each student did. It also carries the exit-ticket sort, the buckets into which exit-ticket answers are grouped. Both documents are part of every package, whereas student materials are conditional.